`find-and-use-lucid-templates` is a skill included in the Lucid plugin for Claude, the marketplace plugin that creates visuals editable in Lucidchart and Lucidspark. Its listing calls it "A guide for creating new documents." The guide explains how to use template documents and when to use them, so that new documents align with company standards, user preferences, best practices and stable formatting.